Why might a Claude API bill go up after an agent starts clearing stale tool uses and old thinking on the server? Each pass changes the cached conversation, which works against prompt caching, and the run measured for the platform docs ended with costs above savings. The feature doing the clearing is context editing. Reach for it when the context window needs room, not when the aim is a lower bill.